The Owkin connector for Claude, which currently powers the HistoPLUS agent, provides eight tools. Its entry on the Claude marketplace lists them in this order:

- `list_cell_types`
- `list_cohorts`
- `features_description`
- `filter_slides`
- `get_histomics`
- `display_slide_thumbnail`
- `survival_analysis`
- `histoplus_help`

Owkin describes HistoPLUS as an agent that transforms H&E slides from the TCGA database into granular, queryable insights.